**`admin`, `developer` and `user` on a self-hosted Claude Managed Agents server**

`admin` sees and changes all agents, skills, sessions, vaults, and memory stores on a self-hosted Claude Managed Agents server. It also creates, changes, and deletes environments and creates their keys. The shared server API key has that same access. `developer` and `user` see and change only the agents, skills, sessions, vaults, and memory stores that the caller created; for environments, they can list them, read them, and run sessions in them.